**Reference: which interview answers drive which law-student skills**

In Anthropic's claude-for-legal law-student plugin, the setup skill `/law-student:cold-start-interview` collects information that other skills consume later. The table compares three kinds of input: Part 1 answers about the student's situation, the Part 2 learning style, and the Part 4 study materials.

| Input | Skill it feeds | Effect |
|---|---|---|
| Part 1 answers | `/law-student:study-plan`, `/law-student:outline-builder` | Classes become scheduled study blocks |
| Exam formats | `/law-student:exam-forecast`, `/law-student:irac-practice` | Formats drive what the student is prepared for |
| Bar jurisdiction and target date | `/law-student:bar-prep-questions` | MBE sets and essay practice are scheduled backward from the date, filtered to the jurisdiction's essay subjects |
| Learning style | `/law-student:socratic-drill`, `/law-student:irac-practice`, `/law-student:cold-call-prep` | Drill-me pushes back without giving the answer; explain-to-me scaffolds first, then tests |
| Materials | `/law-student:outline-builder` | Supplies the student's format and depth |
| Past exams | `/law-student:exam-forecast` | Supplies professor patterns |
| Graded essays | `/law-student:legal-writing` | Supplies the student's writing voice |
| Materials | `/law-student:irac-practice` | Supplies feedback patterns |

Some skills draw on several parts. `/law-student:irac-practice` appears three times: it takes exam formats from Part 1, the drill-me or explain-to-me default from Part 2, and feedback patterns from Part 4. `/law-student:exam-forecast` combines the exam format the student reports with patterns found in the past exams the student uploads. `/law-student:outline-builder` uses both Part 1 answers and seed documents from Part 4, "Materials," which is allotted 3-5 minutes.